**Attaching an abort signal to a tool runner after creation**

A run of the Anthropic TypeScript SDK's beta tool runner can be given a new abort signal or new headers while it exists, affecting the API calls and tool executions still to come. To keep the options already set, pass a function that spreads the previous value. A plain object such as `{ signal: controller.signal }` is accepted too. Both forms go to `BetaToolRunner.setRequestOptions()`.

```ts
const controller = new AbortController();
runner.setRequestOptions((prev) => ({ ...prev, signal: controller.signal }));
```